`MissingRequiredClientCapabilityError` is defined in Model Context Protocol (MCP) specification version 2026-07-28 with error code -32021, which the schema also exposes as the constant `MISSING_REQUIRED_CLIENT_CAPABILITY`. A server returns it when processing a request requires a capability that the client did not declare in that request's `clientCapabilities`. When the exchange runs over HTTP, the response status code MUST be `400 Bad Request`.